**Q: We signed the Business Associate Agreement (BAA) with Anthropic last week. That means everything we use from Claude is covered now, correct?**

Not yet. Signing is one of two requirements. Coverage under Anthropic's BAA always needs both (a) a signed BAA and (b) access to Anthropic's products through their HIPAA-ready configurations, such as HIPAA-ready API access or a HIPAA-ready Claude Enterprise plan. For Claude Code, zero data retention (ZDR) also satisfies requirement (b). A product used outside a qualifying configuration isn't covered, even with the agreement signed. Your organization also remains responsible for ensuring that its use of these services complies with the legal obligations that apply to it.